**Q: I've always put my delegates in the `agents` array of a `coordinator` block in Claude Managed Agents. Same thing on `multiagent_20261001`?**

No, the list moves. On the `multiagent_20261001` type in Managed Agents (beta), the roster of agents that yours can delegate to is written under `subagents`:

```
subagents: {"type": "enabled", "predefined_agents": [...]}
```

It holds up to 20 agents, and the entries take the same forms as your old `agents` entries, except for an advisor, which has a separate `advisor` member. The list is optional. The exception is when `subagents.inline_agents` is disabled, in which case it needs at least one agent.

The `{"type": "coordinator", "agents": [...]}` shape is the older type. It remains the only one that Amazon Bedrock accepts.